**Am I charged for compaction again each time I resend the summary block?**

*Q: I keep passing the same `compaction` block back to the Claude API every turn. I see `usage.iterations` on every response now, so is it recompacting and charging me each time?*

It isn't. With the compaction beta enabled (header `compact-2026-01-12`), every response includes `usage.iterations`, the per-iteration usage array, even when no compaction occurred. Its presence alone tells you nothing about whether a summary was written.

Check for an entry whose `type` is `compaction`. That entry shows up only when a new threshold compaction is triggered during the request. Re-applying a `compaction` block from an earlier response adds no compaction cost, and on those requests the top-level `usage.input_tokens` and `usage.output_tokens` remain accurate.